A team generating lengthy engineering reports has opted into a beta that lets a single turn stretch over multiple requests. Some reports arrive incomplete with no error raised, and the team needs to know whether the work can be picked up again.

That beta is Resumable Messages in the Claude Messages API. The response's `stop_reason` field, which says why generation stopped, can hold the beta value `server_timeout`. It means the API ended a request with Resumable Messages enabled at or before its server timeout.

Handling it takes two steps. First, treat the response as truncated, so the partial report isn't delivered as final. Second, inspect `stop_details.resumption` in the response. If it has the type `available`, resume the turn.